Scripts that talk to the Claude API over plain HTTP have to present a credential, and a developer who has signed in with `ant auth login` already has one. What the script needs is the access token of the `ant` CLI's active profile, renewed if it has lapsed or is about to. One command prints that token and handles the refresh beforehand:

```bash
ant auth print-credentials --access-token
```

Its output goes after `Bearer` in the `Authorization` header, never in `x-api-key`, which accepts only API keys. For CI, the method is Workload Identity Federation.